**Q: HIPAA, FERPA, CMEK: can an organization with any of those requirements use Claude Console linked billing?**

Not during the beta. Linked billing connects your Claude Console organization to a third-party app so that Anthropic bills you directly for Claude usage in that app, but the requests themselves run in the app's organization rather than yours. As a result, your organization's business associate agreement (BAA), its encryption keys, and its retention settings, including zero data retention, don't cover those requests. For that reason, an organization with HIPAA, FERPA, or CMEK requirements can't link an app while the feature is in beta.